"Use a different name on invoices" is a checkbox that lets a subscriber to a web-purchased Claude Pro, Max, or Ultra plan show another name, such as a company name, on invoices. It is checked while adding or updating the payment method in Settings > Billing (claude.ai/settings/billing). Otherwise, the name and address on an invoice come from the payment method at the time the invoice was issued. The change applies to future invoices only.